**Prerequisite for Send file content (Inference hooks, Claude Enterprise)**

**Send file content** is the Owner setting that puts an uploaded file's bytes into Inference hooks file frames, which are part of the file checks beta. Before it goes on, the organization's AI security server must accept request bodies up to 64 MiB, the ceiling for a frame of any kind. If the server can't, an Owner must reduce **Largest file size (MB)** until file frames fit beneath the server's limit. That reduction leaves prompt frames as large as before. Many servers default to body limits far below 64 MiB.